A UI developer on a telehealth desktop team wants a label in her C# window to change when a video session is joined, but that news starts in native C++ code. The Zoom plugin's guide "SDK Wrappers and GUI Integration," from Anthropic's knowledge-work-plugins repository, handles this in its example C++/CLI wrapper, `ZoomSDKManager`. It declares a managed delegate and an event, plus a bridge method that raises the event from native callbacks:

```cpp
public delegate void SessionStatusChangedHandler(String^ status, String^ message);

// inside ZoomSDKManager
event SessionStatusChangedHandler^ SessionStatusChanged;

void OnSessionStatusChanged(String^ status, String^ message) {
    SessionStatusChanged(status, message);
}
```

The delegate is callable from C# and carries two strings, a status and a message. She subscribes with `_sdk.SessionStatusChanged += OnSessionStatusChanged;`. The guide's examples note that her handler must update controls on the UI thread, using `Dispatcher.Invoke` in WPF or `this.Invoke` in WinForms.